**Q: I'm staring at a blank list of who qualifies for my study. What kinds of criteria does the clinical-trial-protocol skill's template suggest I think about?**

That list is your inclusion criteria, the characteristics every potential participant must satisfy. Section 5.1 of the NIH/FDA protocol template in the clinical-trial-protocol skill, from Anthropic's anthropics/healthcare repository, offers these to consider: provision of appropriate consent and assent, willingness and ability to participate in study procedures, age range, health status, specific clinical diagnosis or symptoms, background medical treatment, laboratory ranges, and use of appropriate contraception. They are presented as candidates to weigh, and the list is open-ended: the template says additional criteria should be included as appropriate for the study design and risk.